# Glossary: the five `content_unavailable` reasons

In a local session transcript from the Compliance API (a Claude Enterprise user's session on their own machine, read with a Compliance Access Key holding `read:compliance_user_data`), a message whose content cannot be returned has `provenance.type` set to `content_unavailable`. Its `content` array is empty, and `provenance.reason` explains why. The relevant fields look like this:

```json
{
  "role": "assistant",
  "model": null,
  "provenance": { "type": "content_unavailable", "reason": "client_aborted" },
  "content": []
}
```

**`not_captured`.** No content is available for the turn. Read this narrowly: it is not proof that nothing was stored. Content that Anthropic's data-handling policies withhold from the Compliance API carries the same reason, as do single turns inside an otherwise captured session that are unavailable for such reasons.

**`client_aborted`.** The client closed the connection or canceled the request before the response finished, so the response went uncaptured. Only assistant-role turns get this reason. Any partial text that had already streamed to the user's screen is absent from the transcript.

**`cmek_key_revoked`.** Reserved for content encrypted under the organization's customer-managed key while that key is unavailable, such as after it is revoked. You will not currently see it: an unusable key makes the messages endpoint answer 503 Service Unavailable instead, and it is also never reported as `not_captured`. Include a branch for it anyway, for forward compatibility.

**`retention_elapsed`.** The content aged past the retention period.

**`oversize`.** One message went over the per-message size bound. The message still appears in the transcript, only with nothing in `content`. This differs from a long tool string cut by a byte cap, where the block is returned with `"truncated": true`.

Add a default branch as well, since clients should tolerate reasons they do not recognize.